**Worked example: a trip-planning agent that remembers its traveler**

On Monday a user tells a trip-planning agent, built on Claude Managed Agents, that she prefers aisle seats and morning flights. On Thursday she opens a new session, and the agent asks about seats again. This is the default behavior: every Managed Agents session begins with a fresh context, and whatever state the agent accumulated disappears when the session ends.

The remedy is a memory store (in beta), a collection of text documents scoped to the workspace that carries information such as user preferences from one session to the next.

**Step 1: create the store.** With the Python SDK:

```python
store = client.beta.memory_stores.create(
    name="Traveler Preferences",
    description="Seat, airline and schedule preferences for this traveler.",
)
print(store.id)  # memstore_01Hx...
```

The `description` is written for the agent, which receives it as an explanation of what the store holds. The returned `id` has the form `memstore_...` and is the value to pass when attaching the store to a session. In C# and Go, these fields are spelled `Name`, `Description` and `ID`.

**Step 2: seed what is already known.** Seeding is optional, and it can happen before any agent has run:

```python
client.beta.memory_stores.memories.create(
    store.id,
    path="/flights.md",
    content="Aisle seat. Morning departures.",
)
client.beta.memory_stores.memories.create(
    store.id,
    path="/hotels.md",
    content="Quiet room, walking distance to transit.",
)
```

Each call adds one memory, a single document at the given path.

**Why two files?** One memory may be at most 100 kB, roughly 25k tokens, while one store may contain up to 10,000 memories. The recommended layout is many small, focused files instead of a few big ones, so flights and hotels each get their own path.